**Q: Looking at the Zoom Events scopes for access links, attendee actions, basic events, co-editors and email, it seems the `:admin` versions list exactly the same APIs as the plain ones. Have I read that correctly?**

You have. In the classic OAuth scopes reference of the Zoom plugin for Claude (anthropics/knowledge-work-plugins), each Zoom Events scope in those five groups comes as a plain scope and an `:admin` variant, and both members of a pair carry the same associated APIs, sometimes in a different order. Take `zoom_events_basic:read` and `zoom_events_basic:read:admin`: both list List events and Get an event. Their descriptions differ, though, reading "View your Zoom events" for the plain scope and "View all events information" for the admin one. Other pairs, such as the email read scopes, share the description too.